**Q: Got `schema_enforcement_failed` from the Claude Messages API, but the tool call in the response looks mostly fine. Can I just run it?**

No. A `stop_reason` of `"schema_enforcement_failed"` means the model's output didn't match the schema of your output format or strict tool. Discard the response, and don't run its tool calls, however plausible they look.

In practice, an agent loop should check `stop_reason` before executing anything it finds in the response content. The value `"tool_use"` is the one that signals that the model called one or more tools. Code that only scans the content for tool calls, without looking at `stop_reason`, could execute calls from a response that should have been thrown away.